**Q: Where does the ip-legal portfolio skill get new assets from, and what does it pass on?**

In Anthropic's claude-for-legal repository, the portfolio skill receives new asset records from three places: prosecution skills, when an application is filed or a mark clears; clearance skills, when a mark is adopted and a filing is queued; and assignment recordals. In the other direction, it sends "file §8 now" triggers to the attorney, referring to the §8 trademark declaration. A trigger tells the attorney the deadline and what to bring. The skill files nothing itself, and every action it surfaces is for the attorney or foreign associate to execute.